Completed Work is a heading in the conversation summary that the Claude Cookbook's "Session memory compaction" recipe (Python) asks Claude to write when a long session is compressed. It lists actions that were performed successfully, and the prompt demands specifics: the things created, modified or deleted, their exact identifiers, and the values or settings that were applied. The instruction reads:

```text
## Completed Work
Actions successfully performed. Be specific:
- What was created, modified, or deleted
- Exact identifiers (file paths, record IDs, URLs, names)
- Specific values, configurations, or settings applied
```